**Q: I'm registering a federation issuer on Claude Platform. What are my options for giving Anthropic the public keys, and does a private certificate authority work?**

The issuer's `jwks` field in Workload Identity Federation controls how Anthropic gets the public keys that verify your JWT signatures. Its `type` selects one of three modes:

- `discovery`, the default, takes an optional `discovery_base`.
- `explicit_url` takes `url`.
- `inline` takes `keys`.

Those companion fields belong to their own type and are mutually exclusive, so you can't combine `url` with `keys`, for instance. If your issuer serves TLS from a private CA, both `discovery` and `explicit_url` accept an optional `ca_cert_pem` string.